Month-end close, audit prep and the ongoing job of keeping the books clean involve journal entries, reconciliation, financial statements and variance analysis. An accounting or finance team that wants to move through this work faster in Claude Cowork can add the plugin built to streamline those workflows, which is named Finance.